**Q:** I used the Claude Science desktop app with two different accounts on one computer. Can I pull both sets of projects into one Claude account?

**A:** Often, yes. At claude.ai/move-claude-science you can also add work from another account or organization that you used in the standalone Claude Science app on the same computer. There are limits, though. Some organizations' work can't be added to another organization. You also may not be able to add work from a Team or Enterprise organization that you've left, or one that you use with a different login.

The uploaded copy follows the settings of the account or organization you add it to, so make sure you're allowed to move the work there before you do it.